Consider a Go helper function that connects to an MCP (Model Context Protocol) server, converts its tools with `mcp.NewBetaTool(mcpTool, session)`, and returns them for the Claude API SDK's beta tool runner to use later. If that helper also defers the close, the connection ends when the helper returns, before the runner has done its work. The session must remain open until the runner is done, so the place for `defer session.Close()` is right after connecting, in a function that lasts for the whole run.

```go
defer session.Close() // keep it open until the runner is done
```